`1m` is the finest time granularity on `/v1/organizations/usage_report/messages` and is meant for minute-level analysis. Its default limit is 60 buckets and its maximum limit is 1,440 buckets, a bucket being one fixed interval of aggregated usage. Select it with `bucket_width=1m`. The endpoint is part of the legacy Usage and Cost API on Claude Platform, supported for Claude Console organizations with Admin API credentials. New integrations should go to the Usage and Cost Analytics API, which is in beta.